**`error.details.error_code` in Claude Tag List Bundles**

`error.details.error_code` is the location in the response body where List Bundles reports its method-specific error code, for example `api_key_scope_missing`. List Bundles is the beta Claude API method that lists an organization's Claude Tag Bundles at `GET /v1/organizations/claude_tag/bundles`. Its specific codes are not the full set of failures: like any method, it can also return the Claude API's general HTTP errors.